**Q: I updated one setting on a Slack channel, and the response shows `"guest_policy": null`. Did I wipe the policy?**

Not if you left it out of the request, because an omitted setting stays unchanged. In the Claude Tag API (beta, for Claude Enterprise organizations only), responses to a setup or an update always hold stored values: what the channel or workspace itself stores, with `null` for each setting it doesn't. Your channel simply stores no guest policy. A `GET` read behaves the same by default, since `include_inherited` is `false` unless you set it.

To see the policy in effect, make a separate `GET` with `include_inherited=true`. Adding that parameter to a setup or update returns `400`, and so does a value that isn't a boolean.